An IT administrator at a logistics company watches Windows laptops with an audit tool that logs each program a user launches. A developer's Claude Code session clearly searched a notes file with `cat notes.txt | grep TODO`, yet the audit log shows no `cat` or `grep` process.

The explanation is how Claude Code's Bash tool works on Windows: some read-only Bash commands can run inside Claude Code itself, without starting the programs the command names.

When security or audit tools need those commands to run in Git Bash, the administrator sets an environment variable to `1`:

```
CLAUDE_CODE_DISABLE_IN_PROCESS_SHELL_READS=1
```

With that variable set, these read-only commands run in Git Bash instead of inside Claude Code.